A market-research agent reads dozens of pages through a fetch tool and runs out of room before finishing its analysis. As a workaround, the developer wrote code that pastes a home-made digest into a fresh conversation.

Compaction at a token threshold replaces that code. It is one of two kinds of compaction supported by the tool runner, the beta SDK helper that runs Claude's tool calls in a loop. When the conversation reaches a token threshold, which the developer can set, the API summarizes it. The runner then includes the summary in its later requests automatically, which lets the task carry on beyond the context window.

To turn it on, the developer adds an entry of type `compact_20260112` to the `edits` array of the runner's `context_management` parameter and creates the runner with the `compact-2026-01-12` beta. A runner configured this way cannot also compact on demand.